Amazon Bedrock's Converse API takes Claude's system instructions in a parameter named `system`, which sits at the top level of the request. That parameter is the Converse route for system instructions on the `bedrock-runtime` endpoint. Adding system instructions in the middle of a conversation is done with the other API, InvokeModel, which offers mid-conversation system messages on select models (Claude Sonnet 5 is excluded).